**Shell session: five minutes inside a container that cannot federate**

These commands diagnose a container whose Anthropic SDK client should use Workload Identity Federation, in which the SDK exchanges an identity provider's JWT for a short-lived Claude API token.

First, list the variable names in the environment:

```bash
env | cut -d= -f1 | grep '^ANTHROPIC_'
```

Without an active profile, the SDK needs `ANTHROPIC_FEDERATION_RULE_ID`, `ANTHROPIC_ORGANIZATION_ID`, and either `ANTHROPIC_IDENTITY_TOKEN_FILE` or `ANTHROPIC_IDENTITY_TOKEN`. A gap makes it report missing credentials; fill all three or configure a profile. If `ANTHROPIC_API_KEY` or `ANTHROPIC_AUTH_TOKEN` is listed, the SDK uses it in place of federation, so unset it.

Second, look for the token file:

```bash
ls -l "$ANTHROPIC_IDENTITY_TOKEN_FILE"
```

The SDK opens this path lazily, at exchange time, so a wrong path surfaces as a file-not-found error on the first request. Confirm that the projected-token volume is mounted and that the path matches.

Third, decode the claims:

```bash
JWT=$(cat "$ANTHROPIC_IDENTITY_TOKEN_FILE")
jq -rR 'split(".")[1] | gsub("-";"+") | gsub("_";"/") | @base64d | fromjson' <<< "$JWT"
```

Read `exp`. Once it lies more than the 30-second skew window in the past, the exchange returns `401 authentication_error`. Check that the provider projects a fresh token and that the SDK rereads the file.

Last, isolate the issuer:

```bash
jq -rR 'split(".")[1] | gsub("-";"+") | gsub("_";"/") | @base64d | fromjson | .iss' <<< "$JWT"
```

Compare the output with the registered `issuer_url` byte for byte. A different scheme or an extra trailing slash also produces a `401 authentication_error`.